**`getTrialDetails` (Zoom Commerce API)**

`getTrialDetails` gets the trial details for an end customer, who is identified either by their Zoom account number or by the trial ID. It is a GET operation of the Zoom Commerce API whose path ends in the placeholder `{trialReferenceId}`:

```http
GET https://api.zoom.us/v2/commerce/trials/{trialReferenceId}
```

The operation is the last of five under the Subscription tag in `commerce.md`, part of the rest-api skill of the partner-built Zoom plugin in anthropics/knowledge-work-plugins.